**Verifying that trial quality requirements were fulfilled**

Verifying that the quality requirements for trial-related activities have been fulfilled calls for operational techniques and activities, and these are carried out inside the trial's quality assurance system. Section 1.47 of ICH E6, the Good Clinical Practice guidance of the International Conference on Harmonisation, gives them a definition that the protocol template in the clinical-trial-protocol skill (Anthropic's anthropics/healthcare repository) cites. The term defined there is quality control, abbreviated QC.